# Code review: "Enable Claude Code telemetry for the team"

The pull request adds OpenTelemetry variables to the repository's `.claude/settings.json`:

```json
{
  "env": {
    "CLAUDE_CODE_ENABLE_TELEMETRY": "1",
    "OTEL_METRICS_EXPORTER": "otlp",
    "OTEL_LOGS_EXPORTER": "none",
    "OTEL_EXPORTER_OTLP_PROTOCOL": "grpc",
    "OTEL_EXPORTER_OTLP_ENDPOINT": "https://collector.example.com:4317",
    "OTEL_METRIC_EXPORT_INTERVAL": "10000"
  }
}
```

**Blocking: this file can't enable export.** Claude Code ignores OpenTelemetry exporter variables found in a repository's `.claude/settings.json`, and renaming the file to `.claude/settings.local.json` gives the same result. A repository has no means to switch telemetry on, select its destination, or capture content with these variables.

**Suggested fix.** To cover all users, ask an administrator to place the variables in the `env` block of the managed settings file, adding `OTEL_EXPORTER_OTLP_HEADERS` with a value such as `Authorization=Bearer example-token` if the collector needs it. The alternative is per person: each developer sets them in their shell or in `~/.claude/settings.json`.

**Check intent: `OTEL_LOGS_EXPORTER` is `none`.** This line is an exception to the rule above. A repository is allowed to turn a signal off by setting its exporter selector to `none`. If this merges, logs are off for sessions in this repository unless managed settings, a `--settings` file, or the environment that Claude Code starts from sets `OTEL_LOGS_EXPORTER`. Delete the line if the team wants events.

**Minor: a debugging interval was left in.** `OTEL_METRIC_EXPORT_INTERVAL` is in milliseconds and defaults to 60000. The value 10000 suits debugging and should be reset for production use, so don't carry it into the new location. Its counterpart for logs, `OTEL_LOGS_EXPORT_INTERVAL`, defaults to 5000 ms.